**Gateway returns just `invalid beta flag`. What does Claude Code do with that?**

It guesses. A bare `invalid beta flag` names no value, so Claude Code's retry by name doesn't apply, and Claude Code guesses which `anthropic-beta` value the upstream refused. If the request carried a value it guesses at, your LLM gateway sees the request again with that value removed.

The guess may not clear the error. If the `400` still reaches the developer, change the gateway so that its error message names the rejected value. Use either the API's `Unexpected value(s)` sentence listing the value for the `anthropic-beta` header, or `capability_rejected: beta_header:` followed by the value.